**After the PAR call, do I repeat `scope`, `state` and `redirect_uri` on the authorize URL like in a classic OAuth redirect? This is Claude Platform OAuth.**

Leave them off. Those values already went in the pushed authorization request (PAR). In Claude Platform OAuth (beta), the PAR endpoint answers with HTTP 201 and two fields, `request_uri` and `expires_in`. Your app then sends the person's browser to the approval page with only two parameters: your `client_id` and the returned `request_uri`. With placeholder values:

```
https://auth.claude.com/oauth/authorize?client_id=YOUR_CLIENT_ID&request_uri=REQUEST_URI_FROM_PAR
```

If your HTTP code treats only status 200 as success, adjust it to accept the 201 from PAR.